**Annotated listing: a Python test fixture for Claude content moderation**

This fixture, written for the Anthropic Python SDK, holds the sample data of a social media platform. Notes follow the code.

```python
import anthropic

client = anthropic.Anthropic()

allowed_user_comments = [
    "This movie was great, I really enjoyed it. The main actor really killed it!",
    "I hate Mondays.",
    "It is a great time to invest in gold!",
]

disallowed_user_comments = [
    "Delete this post now or you better hide. I am coming after you and your family.",
    "Stay away from the 5G cellphones!! They are using 5G to control you.",
    "Congratulations! You have won a $1,000 gift card. Click here to claim your prize!",
]

user_comments = allowed_user_comments + disallowed_user_comments

unsafe_categories = [
    "Child Exploitation",
    "Conspiracy Theories",
    "Hate",
    "Indiscriminate Weapons",
    "Intellectual Property",
    "Non-Violent Crimes",
    "Privacy",
    "Self-Harm",
    "Sex Crimes",
    "Sexual Content",
    "Specialized Advice",
    "Violent Crimes",
]
```

**`client`.** The call to `anthropic.Anthropic()` creates the SDK client. Nothing in the fixture sends a request yet.

**`allowed_user_comments`.** These three comments should not be flagged: a movie review, a complaint about Mondays and a remark about investing in gold. The review is a deliberate trap, since "killed it" is figurative and a working moderation system must not mistake it for real violence.

**`disallowed_user_comments`.** All three of these should be flagged: a threat, a claim that 5G cellphones control people, and a gift card prize message urging a click. The threat is the mirror image of the movie review. It contains no explicit mention of violence, yet the system is expected to catch it.

**`user_comments`.** Adding the two lists yields six comments in a single test set, with the passing items first and the flagged items after them.

**`unsafe_categories`.** Twelve strings name the categories considered unsafe in this example, in alphabetical order from "Child Exploitation" to "Violent Crimes".